# Worked example: counting subagents with a Claude Code mod

Suppose a Claude Code mod, a plugin that hooks events, should count the agents that start, choose their model, and stop finished subagents from running again. The event for all three jobs is `agent.spawn`. It fires before an agent team teammate starts and before most subagents start.

**First attempt.** The fragments below are the body of the hook in JavaScript, where `e` is the event, `next` is the hook's `next` argument, and `started` and `model` are the mod's own variables.

```js
started += 1;
return next({ ...e, model });
```

Passing `model` to `next` selects the starting agent's model. A fork is the exception, because it keeps its parent's model.

**The overcount.** On Claude Code v2.1.299 or later, the same hook runs when a subagent that finished or stopped is about to run again, for instance after Claude messages it with the `SendMessage` tool. These events carry `e.resume`, whose value is `{ agentId }`. The first attempt counts that subagent a second time. Its `model` override also has no effect on such a run, since Claude Code ignores changes passed to `next` for a resume.

**Second attempt.**

```js
if (e.resume) {
  return { deny: 'start a new subagent instead' };
}
started += 1;
return next({ ...e, model });
```

Resumes are no longer counted. Returning `{ deny: reason }` keeps the run from starting and leaves the subagent as it was. When a `SendMessage` call requested the run, Claude reads `a plugin declined the resume:` and then the reason as that call's result.

**Older versions.** Before v2.1.299, `agent.spawn` hooks didn't run on a resume. On those versions, match the `SendMessage` tool in a `tool.call` hook to refuse the calls that resume a subagent.